When file work goes past what the built-in tools cover, the claude-code-setup plugin's claude-automation-recommender skill has a specific MCP (Model Context Protocol) server to suggest. Its reference file, `mcp-servers.md`, cites batch processing as an example of complex file operations, monitoring changes as the purpose of file watching, and custom patterns as the example of advanced search. For each of these cases the suggested server is Filesystem MCP.